# Reading trial results after a switch to adaptive thinking

Before traffic moves from extended thinking (`"enabled"` with `budget_tokens`) to adaptive thinking (`"adaptive"` with `output_config.effort`) on the Claude API, a sample of real requests should be run and compared with earlier results. The comparison covers answer quality, latency and thinking token usage, which is reported in `usage.output_tokens_details.thinking_tokens`. The table explains several things that such a trial can show.

| Observation | Explanation | Response |
| --- | --- | --- |
| The first request after the change misses the prompt cache | Thinking settings are part of the cached prompt | Expected |
| `stop_reason` is `max_tokens` | The response reached the `max_tokens` limit | Raise `max_tokens` or lower the effort level |
| Thinking text is empty on a Claude 4.7 or later model | These models return empty thinking text by default | Set `display` to `"summarized"` |
| Earlier thinking is billed as input after leaving Claude Haiku 4.5 | Claude 4.6 and later models keep earlier thinking blocks in the context, while Claude Haiku 4.5 strips them | Account for it in the comparison |

The last two rows describe defaults to check when the migration also changes the model.

The trial is also where the effort level gets decided. Begin with the level recommended for the model, run the same evaluations at other levels, and choose from the results. The former `budget_tokens` figure should not be translated into a level, however carefully it was tuned.